The policy-monitor skill in Anthropic's claude-for-legal repository handles an unconfigured setup explicitly. If the `## Outputs` section of the ai-governance-legal config file still contains `[PLACEHOLDER]`, Claude is to say that outputs aren't configured yet. A direct-query check remains available: the user describes the planned practice and Claude diffs it against the current AI policy. The crawl sweep of the outputs folder is not enabled until the user runs `/ai-governance-legal:cold-start-interview` and provides the outputs folder path.